Seeing `"enabled": null` on a Slack channel does not reveal whether Claude is on or off there. The `null` signals that the on/off state is inherited, so an audit script has to read what applies in the channel to get the answer. Inherited values are missing because only the channel's own stored values appear in its `settings` object, as returned by the Claude Tag API, the Claude Enterprise beta for managing Claude as a teammate in Slack.